**Q: Zoom Contact Center iOS SDK. How do I set up the context?**

It takes three steps, according to the iOS lifecycle reference in the contact-center skill of the partner-built Zoom plugin in Anthropic's knowledge-work-plugins repository:

1. Create a `ZoomCCContext`, the object that carries the context configuration.
2. Configure its user name and cache folder. Share settings can be configured at this step too, but they are optional.
3. Set the context on `ZoomCCInterface.sharedInstance()`.

The reference calls this sequence context initialization and lists it first, ahead of service initialization, which begins with building a `ZoomCCItem` and choosing a channel type.